**Briefing: storefront connectors in the Small Business plugin**

Anthropic's Small Business plugin recognizes two storefront connectors, Shopify and Square. The plugin's connector map, a reference file of the smb-router skill in the repository anthropics/knowledge-work-plugins, describes what each one exposes and where skills have to work around a limit.

*Shopify.* This connector holds orders, customers, products with images, stock levels and ShopifyQL analytics. It holds no payouts, because the connector's scopes exclude Shopify Payments. As a result, settlement timing is asked of the owner and is never inferred. Inventory reads have a fixed shape as well: each read takes one `productId`.

*Square.* Orders with line items, a catalog with images, inventory counts, payments and payouts are all within this connector's reach. Two cautions apply. Payments are listed for one location per call, so skills iterate over locations. Payouts can also be structurally absent on a production account, even though the connector lists them among what it holds.

*Payout data compared.* With Shopify the absence of payouts follows from the connector's scopes. With Square payouts are part of the connector, but a given production account may not have them.

*What a storefront unlocks.* A gate is the connector condition for a skill's connected path. Where a gate is written as "a CRM, a payments connector, or a storefront," either Shopify or Square satisfies it with nothing else connected. The map's reasoning is that order history shows who bought what and when.